# Habits from other REST APIs that don't carry over to the Claude Tag API

Developers often bring expectations from other services to the Claude Tag API (beta, for Claude Enterprise organizations only). Several need adjusting.

| Habit | Behavior of the Claude Tag API |
| --- | --- |
| Add an `Idempotency-Key` and retry a create blindly | No endpoint takes that key. A repeated create-Bundle request yields a second Bundle. |
| Guard an update with a precondition | No request takes one. Of two writes in sequence, the later wins. |
| Expect a retry to return the original status | The resource ends up the same, but the status can be `200`, `409` or `404`. |
| Use `limit` to cap total results | The SDK's auto-paginating iterator and the `ant` CLI keep fetching pages beyond it. |

**Creating Bundles.** When the request times out or returns `5xx`, wait briefly and list your Bundles before sending it again.

**Other retries.** Every other change can be repeated safely. A second attach of a Bundle gives `200` and the Bundle target that already exists. A second add of the same credential or domain entry gives `409` with `credential_already_exists` or `domain_already_exists`, and nothing is duplicated. A second `DELETE` gives `404`.

**Overlapping edits.** If two callers change one setting or one Bundle's instructions, a write overwrites whatever was saved since its caller's read. When the competing change arrives during your request, yours can fail with a `409` conflict error.

**Paging.** Automatic paging has exceptions: cURL and the CLI's `--format raw` leave each page request to you.